A freelance consultant builds plugins for several clients. His own account is a Claude Platform organization, managed in the Claude Console, and he plans to use it to test-check each client's GitHub marketplace before delivery.

That plan does not work from his own organization. The check he wants is Validate Plugin Marketplace Repository (`POST /v1/organizations/plugin_marketplaces/validate_repository`), which belongs to the Plugins API, and the Plugins API is available to Claude Enterprise organizations only. Claude Platform (Claude Console) organizations cannot use it. Organizations with HIPAA readiness enabled cannot use it either.

The validation has to come from a Claude Enterprise organization without HIPAA readiness enabled, using an Admin API key with the `read:plugins` or `write:plugins` scope. The consultant asks a client that meets those conditions to run the request against the public repository and send him the report.